Corporate Legal, one of the Claude plugins for legal professionals, is described by Anthropic as "M&A diligence at scale." It extracts issues from a data room, builds disclosure schedules, drafts board consents, tracks the closing checklist, and runs tabular review across hundreds of agreements. Its setup is modular, covering four areas: deals, board work, public company governance, and entity compliance. A plugin here means a package of skills, subagents, and connectors that is installed in Claude for a practice area.